**Making room in a long conversation without losing thinking**

To reduce a growing transcript on Sonnet 5.5+ or Claude Fable 5.2 while keeping `thinking` blocks valid, it matters who does the reducing. If the application cuts old turns or compacts them itself, the history it sends differs from the one in each block's `signature`, and the preserved-thinking check fails. Because that check examines only the conversation as sent, two mechanisms run by the Claude API are never treated as edits: threshold compaction and context editing.